**Is it safe to assume one row equals one project when I group cost by `claude_project_id`?**

Not always. When a claude.ai project has been upgraded to the new projects experience, the Usage and Cost Analytics API can list it under two IDs, and a report grouped by project can then hold two rows for it. Code that counts rows to count projects could overcount, and code that takes a single row as the project's full cost could miss part of it. If any of your projects were upgraded, check for a second ID before you charge their cost back. Grouping by project is a beta feature for Claude Enterprise organizations with access to project tags.